The scheduled-digest README in Anthropic's commerce-agents repository gives advice on operating `run_morning_digest.py`, the script that produces the merchant digest without an operator. It says to run the script from any job runner on the store's morning schedule and to supply the credential from the runner's secret store. It also says to keep the JSON file written by `--out` as the job's artifact, and to let the exit status drive retries.

```bash
python merchant-agent/managed-agents/scheduled-digest/run_morning_digest.py --out digest.json
```